**Deploying the Month-End Closer template**

The Month-End Closer managed-agent template in Anthropic's anthropics/financial-services repository is deployed in three shell lines. Two of them export environment variables, `ANTHROPIC_API_KEY` and `GL_MCP_URL`. The third runs the repository's deploy script with the slug `month-end-closer`, using a path relative to the template's own directory:

```bash
export ANTHROPIC_API_KEY=sk-ant-...
export GL_MCP_URL=...
../../scripts/deploy-managed-agent.sh month-end-closer
```

Example steering events for the deployed agent are kept in the file `steering-examples.json`.